# Worked example: timing a trial that was retried

This example applies the latency rules in the audit checklist of the `eval-audit-and-sweep` skill, part of Anthropic's "Picking the Right Model" workshop materials. The checklist itself describes a request retried three times with exponential backoff and thirty seconds of sleeping; the remaining figures here are hypothetical.

Suppose the final attempt succeeds. Its first token arrives 1 second after it is sent, its last token arrives 11 seconds after it is sent, and it produces 500 output tokens.

**Step 1: start the clock at the right moment.** Time-to-first-token (TTFT) and time-to-last-token (TTLT) both run from the sending of the final, successful request. TTFT is 1 second and TTLT is 11 seconds. The checklist leaves four things out of both: client-side retry loops and their backoff sleeps, time spent in a local queue or semaphore before sending, connection setup that a real deployment would amortise away, and post-processing after the stream closes.

**Step 2: compute throughput.** Output-tokens-per-second (OTPS) covers the decode phase of the successful attempt only:

```
OTPS = output tokens / (TTLT − TTFT) = 500 / (11 − 1) = 50
```

Dividing 500 by the total wall-clock time, which exceeds 41 seconds once prefill and the sleeps are counted, would give roughly 12 or less. The checklist warns that this method systematically penalises whichever configuration happened to hit more transient errors.

**Step 3: keep the overhead, but separately.** The thirty seconds are a fact about the test rig that day. The trial record should still hold the number of attempts, the total wall-clock time with retries and backoff included, and the reason each failed attempt failed, in fields distinct from TTFT, TTLT and OTPS. The clean figures are for comparing models, and the wall-clock figure shows what a real user would experience.